Once I approve the rule table, what does the tres-erp-rule-suggestions skill check before anything is written to Tres Finance?

Step 7 of this skill in the TRES Finance plugin for Claude Code has three parts. Claude writes the approved rules to `data/<org_name>/rules.json`. It then validates them: every account UUID in `rules.json` is cross-referenced against `chart_of_accounts.txt`, the chart of accounts fetched earlier, and any UUID not found is flagged. Duplicate rule names are checked too. Only after you confirm does Claude apply each rule through the tres-finance MCP server, calling this mutation once per rule:

```graphql
mutation { upsertRule(rule: $ruleInput) { status } }
```